**Q: How do I ask the Zoom Video SDK for one participant's video at a particular resolution, and what are the quality values?**

Use the `VideoQuality` enum. According to the HD Video Resolution guide in the partner-built Zoom plugin, part of Anthropic's knowledge-work-plugins repository, it has five values: `Video_90P` = 0, `Video_180P` = 1, `Video_360P` = 2, `Video_720P` = 3 and `Video_1080P` = 4. The guide shows two ways to subscribe at a specific quality. `stream.attachVideo` takes the user ID and the quality, while `stream.renderVideo` also takes a canvas and numeric arguments:

```javascript
// Attach video at specific quality
await stream.attachVideo(userId, VideoQuality.Video_720P);

// Or with renderVideo
await stream.renderVideo(canvas, userId, 1280, 720, 0, 0, VideoQuality.Video_720P);
```

Both calls in this example request 720p.